Test users are the only people who can link a Linked billing OAuth app until it goes live. That shapes the order of work in Claude Platform OAuth (beta): set up the app, add the person who approves for the test customer as a test user, link and bill that test customer, and then test and publish the app. Linked billing lets customers pay for a product's Claude usage through their own Claude organization.